**Q: After approving a connector request, I want to post the connector's name and link to our team channel. Does the response include them?**

Yes, inside `directory_connector`. The response of the Admin API's Approve Connector Request endpoint (`POST /v1/organizations/connector_requests/{directory_connector_id}/approve`) uses this object to describe the directory connector that members asked for. It has six fields, shown here with placeholder values:

```json
"directory_connector": {
  "id": "id",
  "description": "description",
  "directory_url": "directory_url",
  "name": "name",
  "type": "directory_connector",
  "url": "url"
}
```

The `id` is the listing's ID in the connector directory (prefixed `mcpd_`), the same value as the `directory_connector_id` path parameter. It differs from the top-level `connector_id`, which identifies your organization's own Connector. The Connectors API is in beta (header `anthropic-beta: ce-connectors-2026-09-16`) for Claude Enterprise organizations without HIPAA readiness enabled.